# Design note: a per-user report on Claude Cowork activity

**Goal.** Produce an internal report of how each member uses Claude Cowork, Anthropic's product for delegating multi-step work.

**Data source.** The report uses the Claude Enterprise Analytics API, which offers programmatic access to Cowork usage data. It is available on the Enterprise plan only.

**Granularity.** The API aggregates data per day, so the smallest unit in the report is one user on one day.

**Metrics to keep**

| Metric | Form |
|---|---|
| Sessions started | Distinct count |
| Tool actions completed | Count |
| Dispatch turns | Count |
| Messages sent | Count |
| Skill invocations | Total and distinct |
| Connector invocations | Total and distinct |

**Decision 1: show dispatch turns on their own.** A dispatch turn represents autonomous background work. Because the metric is exclusive to Claude Cowork, the report does not set it against Chat or Claude Code.

**Decision 2: keep total and distinct counts.** Skills and connectors are reported both ways, and the report preserves both numbers.

**Decision 3: include the unified category in sums.** On Enterprise plans, the unified Claude experience brings Chat and Cowork together. When a member has it, the API files that member's chat and Cowork usage under `Chat and Cowork unified` rather than under either product, and the claude.ai admin dashboard does the same. Every sum of Cowork spend, tokens or messages therefore includes this category. Without it, the report would show an apparent decline as members move over.